**Q: We wrap our grader in a catch-all that records a score of zero on any timeout or crash. Fine for a Claude API eval?**

No, because that charges the model for a fault in your scoring code. When the grader crashes, record the row like this and don't count it as a model failure:

```text
status: error
```

The error status is only half the fix. A grader has to cope with the longest output a model might produce, without truncating it, timing out or crashing. Try it on a very long response before the full run, and repair whatever breaks so that lengthy outputs get scored on their complete content.